Claude Sonnet 5.6 is an Anthropic model built for everyday coding and professional work. Anthropic aims it at high-volume tasks and names three examples: fixing bugs, drafting reports, and filling in forms. It was announced in the Claude changelog together with Claude Opus 5.6, and Anthropic said the two models improved on Sonnet 5.5 and Opus 5.5.